A developer types `/fast on` in the Claude Code VS Code extension and gets a message that her organization has disabled fast mode, the option that gives speed at a higher cost per token. A coworker in a terminal turns it on without trouble. The cause is `fastModePerSessionOptIn`, which Owners on Team or Enterprise plans can deploy organization-wide through server-managed settings:

```json
{
  "fastModePerSessionOptIn": true
}
```

The key normally requires each person to run `/fast` per session. When managed settings set it, Claude Code also refuses `/fast on` anywhere other than an interactive terminal session. The refusal covers non-interactive mode, the VS Code extension and cloud sessions. To get fast mode under this policy, she needs to work in an interactive terminal session and run `/fast` there.